The Darwinbox MCP server, through which Claude works in the Darwinbox HR platform, lists tools for expenses, goals and employee search in its Claude marketplace entry. Two concern expenses: `darwinbox_add_expense_report_comment` and `darwinbox_add_unlinked_expenses_to_report`. Goals are handled by `darwinbox_add_edit_goals`, and employee search by `darwinbox_active_employee_search`. Availability depends on the modules and tool visibility configuration that the user's organization has enabled.